It is late evening, and Hiro, a hobbyist game designer on Claude Pro, has hit his usage limit in the middle of reworking a rulebook. His usual fix is to close the laptop and come back once the session resets.

Upgrading to the Claude Max plan lets him continue now. When a Pro user moves to Max, usage starts fresh on the Max limits right away, so someone who has reached the Pro limit can keep using Claude without waiting for the session to reset.

Hiro logs in to his Claude account, selects "Upgrade to Max," chooses the 5x or 20x usage tier and confirms the upgrade. The change applies immediately. Max is a paid plan for individual consumers and renews automatically by default.